A company serves three tenants with self-hosted Claude Managed Agents, and one of those tenants runs both trusted and untrusted code. Keeping all of this apart takes four deployments: one for each of the two single-level tenants, and two for the tenant with mixed code. Putting the mixed tenant's code in two environments of one deployment would leave its trust levels unseparated. The boundary that isolates is the deployment, which covers a single tenant at a single trust level.